Sofia's team builds everything in React, including the sales-pipeline board that should show up in Claude Desktop when their tool runs. The sample she found opens the connection with a manual call at the end of a plain script, and she can't see where that belongs in a component.

For an MCP App (an interface displayed for an MCP tool call) written in React, the `useApp` hook from `@modelcontextprotocol/ext-apps/react` handles the connection automatically. Handlers are registered in its `onAppCreated` callback:

```javascript
import { useApp } from "@modelcontextprotocol/ext-apps/react";

function MyComponent() {
  const { app } = useApp({
    appInfo: { name: "My App", version: "1.0.0" },
    capabilities: {},
    onAppCreated: (app) => {
      app.ontoolresult = (result) => {
        // Handle tool results
      };
    }
  });
}
```

`useApp()` is the React counterpart of `app.connect()` in vanilla JS. Handlers such as `app.ontoolresult` aren't invoked until the app is connected.